Two additional workers read a candidate proof or disproof line by line, in its exact text, before the judge that set the goal draws a conclusion. Should the early rounds fail to produce a complete argument, subsequent rounds use more workers each, with most of them assigned to the single step still missing. A Status section in the resulting `proof.md` then states plainly what was proved and what was not. These rules govern `/math-proof:siege`, the judge-and-workers skill in Anthropic's math-proof plugin for Claude Code.